A draft preferences summary may still sit in the Instructions field of Claude for Outlook (Claude for M365) after the add-in has stopped learning from edits, and the saved edits and preferences may remain on the device as well. Removing the summary is something the user can do in Settings. These leftovers are expected, because switching off the learning of draft preferences deletes nothing that was saved while it was on.